# A Plugin Skill's Content, in the Order It Loads

`component-schemas.md` is the reference that the create-cowork-plugin skill points to for Phase 4, the phase in which plugin components are implemented. It belongs to the cowork-plugin-management plugin in Anthropic's anthropics/knowledge-work-plugins repository and specifies the format of each component type. For skills, it describes progressive disclosure, an arrangement in which content enters context in three levels.

**Always present: metadata.** The skill's name and description, about 100 words together, stay in context at all times.

**When the skill triggers: the SKILL.md body.** The core knowledge loads at this point. The disclosure levels size this body at under 5k words. The writing rules in the same reference set a tighter target for authors, asking for a body under 3,000 words and ideally 1,500-2,000. SKILL.md is marked as the required file in a skill directory.

**As needed: bundled resources.** The last level has no size limit and covers three directories that sit next to SKILL.md:

- `references/` contains detailed docs loaded on demand, and it is where the reference says to move detailed content out of the SKILL.md body.
- `examples/` contains working code examples.
- `scripts/` contains utility scripts.

Applied to a skill such as the sample `api-design`, the levels work like this. Its name and its description, which quotes phrases like "design an API", are in context from the start. The body of its SKILL.md arrives once the skill triggers. A file such as `references/patterns.md` would load only when needed.